After a customer switches the Claude organization through which your app bills them, don't assume that their earlier spending limit still holds. The user profile is the same before and after the move, yet the first organization's spend cap for your app stays behind and isn't transferred to the other organization. This holds for organization moves in Linked billing, a feature of Claude Platform OAuth, which is a beta service.